`anthropic-version` and `anthropic-beta` are the two Anthropic headers that the beta List Agents endpoint (`GET /anthropic/v1/agents`) for Claude Managed Agents on Amazon Bedrock accepts. Both are optional. The first takes a string, and the second takes an array of beta values. The endpoint's example request sets them to these values:

```
anthropic-version: 2026-10-21
anthropic-beta: managed-agents-2026-04-01
```